The card "Ask your IT team to fix the configured SSH program" can appear in Claude Desktop even when the `sshClientPath` setting is absent. On macOS or Linux, this happens in an SSH remote session if `sshTransport` is set to `system-openssh`, the value for the device's OpenSSH client, and the device can't start its own `ssh`. The program's path is under **View details** on the card.